**Which broad roles hide code-running permissions?**

An admin reviewing IAM grants for Claude Tag's Google Cloud connection looks for two permissions in particular: `iam.serviceAccounts.actAs` and `aiplatform.customJobs.create`. Both open a way for Claude to execute code as a service account, which could yield a Google credential usable outside Claude. They can arrive together through a single broad grant. Four of Google Cloud's basic roles contain the pair, namely **Owner**, **Editor**, **Admin**, and **Writer**, so none of these belongs on the federated identity or on the service account that Claude acts as.